**Building an allowlist: Opus and Sonnet IDs for streamed thinking summaries**

*Q: Our model picker should enable a "show reasoning summary" toggle only where it works. I need the exact Opus and Sonnet IDs.*

Streaming thinking summaries on the Claude API, requested with `"display": "summarized"` in the `thinking` parameter, is supported on seven Opus models and four Sonnet models.

Opus: `claude-opus-5-6`, `claude-opus-5-5`, `claude-opus-5`, `claude-opus-4-8`, `claude-opus-4-7`, `claude-opus-4-6` and `claude-opus-4-5-20251101`.

Sonnet: `claude-sonnet-5-6`, `claude-sonnet-5-5`, `claude-sonnet-5` and `claude-sonnet-4-6`.

Note the date suffix on the Opus 4.5 ID. For the toggle's behavior, also remember that Claude Opus 5.6 and Claude Sonnet 5.6 send the summary after the reasoning ends, so it displays after a pause on those two.